**Running in the background doesn't mean running forever**

A podcast service transcodes long recordings with a tool called by a Claude Managed Agents agent. The developer has arranged for producers to keep chatting during transcoding and assumes that, since nobody is blocked any longer, a job may take as long as it likes.

That assumption is wrong. The session uses async tools, the beta feature on select models that is turned on with `async_tools` set to `{"type": "enabled"}` at session creation. A script waits for the tool's result in place of the agent, but each call keeps its time limit. The exception is a call that runs as an MCP Task.

The developer therefore plans each transcoding call around its time limit unless it runs as an MCP Task. The exact limits are covered in Anthropic's script and thread rules for async tools.